A genealogy website's planning meeting has stalled. Everyone agrees on an agent that traces family records with Claude, but the comparison spreadsheet has thirty rows and no conclusion.

One question sorts the options: how much control does the team want to keep, and how much of the implementation does it want to offload to Anthropic? The three build paths line up along that scale. At the control end is the Messages API, where developers write the agent loop and run their own tools and infrastructure. At the offloading end is Claude Managed Agents, where Anthropic hosts the agent loop, tool execution and runtime. The Claude Agent SDK sits in between, providing the loop and tool execution in a process the team operates. Once the genealogy team settles where it stands on that trade, the matching path follows.